**Q: I've designed Rust libraries for years and want to contribute to Anthropic's SDK. What do its reviewers look for in the public API surface?**

REVIEW.md in the anthropic-sdk-rust repository names four public API designs in hand-written code that reviewers report as Important, alongside functional bugs:

- A public struct or enum that cannot gain a field or a variant.
- An option passed by position.
- A trait method or closure for callers to write that has no request or context type to grow in.
- A type from another crate in the public API that the repository's `CLAUDE.md` does not name and that is not behind a Cargo feature.

The last item is flagged only when both conditions hold, so a type named in `CLAUDE.md` or gated by a feature falls outside it.